**Memory reconciliation in `EnvironmentWorker`**

Reconciliation is the two-way sync that `EnvironmentWorker` performs on memory stores during a self-hosted Claude Managed Agents session. In one direction, changes made to the store on Anthropic's side are written to the sandbox's disk. In the other, files that the agent changed are uploaded to Anthropic. The worker reconciles after tool calls, and never more than once per sync interval, which defaults to 15 s. Only the Python, TypeScript and Go SDK workers do this, since the `ant` CLI worker doesn't mount stores.